**"Token expired / not yet valid" immediately after gateway sign-in**

A developer who has just signed in to a Claude apps gateway can still hit a "token expired / not yet valid" error when the host's clock and the identity provider's clock have drifted apart. Out of the box the gateway allows zero seconds of drift as it checks the id_token's time claims. If skew is the cause, give the check some tolerance by raising `oidc.clock_skew_seconds` in `gateway.yaml` above its strict default of `0`.